**Sort order of `listSessions()` results**

`listSessions()` in the TypeScript Agent SDK returns past sessions sorted by `lastModified`, the session's last modified time, in descending order. The first item in the array is therefore the newest session. Combined with `limit`, this ordering selects the most recent sessions: the example prints the title and ID of a project's 10 latest ones.

```typescript
import { listSessions } from "@anthropic-ai/claude-agent-sdk";

const sessions = await listSessions({ dir: "/path/to/project", limit: 10 });

for (const session of sessions) {
  console.log(`${session.summary} (${session.sessionId})`);
}
```